An identity team lead at a publishing house is preparing the company's login service for AI tool traffic. He has a ticket open to create a special MCP-named address where clients can read the service's endpoints, and he cannot find what that address should be called.

No such name exists. For authorization server metadata discovery, the Model Context Protocol (MCP) specification 2026-07-28 uses the default `oauth-authorization-server` well-known URI suffix defined in RFC 8414 Section 3.1. MCP does not define an application-specific well-known URI suffix.

For an issuer such as `https://auth.example.com`, an MCP client looks first at the standard OAuth address:

`https://auth.example.com/.well-known/oauth-authorization-server`

Clients also try the OpenID Connect Discovery 1.0 address, `https://auth.example.com/.well-known/openid-configuration`, for interoperability. The team lead can close the ticket and confirm that metadata is served at one of these standard locations.